**Q: No `routings` tab in the claude-for-manufacturing dataset. Can `quote-build` still get hours?**

It carries on from a lower starting point. The `quote-build` skill finds hours through what the plugin's consolidated dataset contract calls its hours ladder, a ranked series of bases called rungs. When the `routings` tab is absent, `quote-build` starts that ladder at closed-job actuals, or below. It names the tab as missing and never treats the absence as meaning the part has no operations.

The companion tab has a rule too. If `operation_actuals` is absent, the ladder has no rung 2, and the skill names that tab as missing. The contract marks both situations "Degrades", so neither one blocks the skill.